The ip-legal `cold-start-interview` skill, from Anthropic's claude-for-legal repository, tells Claude how to handle questions that need more than a quick tap. When a typed answer is required, Claude says so explicitly ("This one needs a typed answer — I'll wait.") and does not move to the next question until the user responds. For uploads and seed documents, the user has three choices: paste the contents, share a file path, or say "skip for now." A skipped document is flagged as a gap in the practice profile, the configuration file the interview writes, so it can be filled later.